Priya is building a desktop writing assistant on the Claude Agent SDK for Python, and she wants a left-hand panel of past conversations. Her first draft shows dates thousands of years in the future and the word "None" in half the cells.

`list_sessions()` (in `claude-agent-sdk` v0.1.51 and later) returns one `SDKSessionInfo` per stored conversation, with fields meant for such a row: `session_id`, `summary`, `last_modified`, `git_branch`, `tag` and `custom_title`. Her dates broke because `last_modified` is in milliseconds and has to be divided by 1000. The blanks come from `git_branch`, `tag` and `custom_title`, which can be empty and need a fallback.

```python
from datetime import datetime
from claude_agent_sdk import list_sessions

PROJECT_DIR = "/path/to/project"  # the cwd used in query()
for s in list_sessions(directory=PROJECT_DIR):
    print(
        s.session_id[:8],
        s.custom_title or s.summary,
        datetime.fromtimestamp(s.last_modified / 1000).strftime("%H:%M:%S"),
        s.git_branch or "-",
        s.tag or "-",
    )
```